**How do I get a new MCP Interest Group approved?**

*Who signs off, how long does it take, and is a yes permanent?*

SEP-1302, a Model Context Protocol proposal created on 2025-08-05 and kept as a Final historical record, described the process for an Interest Group (a discussion group focused on problems). You begin by filling out a template in the #wg-ig-group-creation Discord channel. A community moderator reviews it and calls for a vote in #community-moderators, which is a private channel. If a majority of members vote positively over a 72-hour period, the group is approved. That result is not locked in: it can be reversed at any time, for example after more input arrives. Core and lead maintainers can also veto.